CloudTrail records four access-denied errors every time Claude checks an AWS KMS key used for customer-managed encryption keys (CMEK). The errors are an expected result of the check. They accumulate at four per check, so two checks of the key add eight entries. An organization that doesn't want to see them can filter them out.